**Q: Which Zoom classic scope lets me pull a webinar's details, registrants, panelists and polls?**

A: Either `webinar:read` or `webinar:read:admin`. The classic OAuth scopes reference in the partner-built Zoom plugin (Anthropic's knowledge-work-plugins repository) associates both scopes with these read APIs:

- **The webinar itself:** List webinars, Get a webinar, Get webinar's token
- **Registration:** List webinar registrants, Get a webinar registrant, List registration questions
- **Panelists:** List panelists
- **Polls and surveys:** List a webinar's polls, Get a webinar poll, Get a webinar survey
- **Setup:** List webinar templates, Get webinar's session branding, Get webinar tracking sources, Get live stream details

`webinar:read` is described as "View your webinars", and `webinar:read:admin` as "View all user Webinars".